**We run on Claude Platform on AWS. Do I list Workspaces with the same bearer-token curl call I've seen for api.anthropic.com?**

The path is the same, `/v1/organizations/workspaces`, but the AWS form of List Workspaces uses a regional host and a SigV4-signed request built from your AWS credentials:

```bash
curl https://aws-external-anthropic.$AWS_REGION.api.aws/v1/organizations/workspaces \
    -H 'anthropic-version: 2026-10-21' \
    --aws-sigv4 "aws:amz:$AWS_REGION:aws-external-anthropic" \
    --user "$AWS_ACCESS_KEY_ID:$AWS_SECRET_ACCESS_KEY" \
    -H "x-amz-security-token: $AWS_SESSION_TOKEN" \
    -H "anthropic-workspace-id: $ANTHROPIC_AWS_WORKSPACE_ID"
```

`$AWS_REGION` appears twice, once in the host name and once in the `--aws-sigv4` string. The access key ID and secret go to `--user`, joined by a colon. The session token travels in the `x-amz-security-token` header, and the `anthropic-workspace-id` header carries the value of `ANTHROPIC_AWS_WORKSPACE_ID`.